**Decision guide: does the DocuSeal plugin for Claude fit the job?**

The Claude marketplace listing for DocuSeal says that the plugin is meant for teams needing e-signatures (electronic signatures) that are fast and simple and that don't take them out of their workflow. The questions below compare a team's needs with the capabilities that the listing states.

**Does the team already have templates?** Existing templates can be found by searching on their name.

**Is the starting point a PDF?** A new PDF can be uploaded to produce a signable form, with its fields detected automatically. PDF is the upload format that the listing names.

**Does more than one person have to sign?** Documents can go to multiple signers, and the stated delivery method is email.

**Will someone need to find out who has signed?** Submissions can be searched whether they are signed or still pending. The search works by submitter name, by email or by template.

DocuSeal's five tools can be set beside these needs. The listing gives only the tool names, so the pairing here rests on what each name suggests.

| Need | Tool whose name matches |
|---|---|
| Find a template by name | `search_templates` |
| Make a signable form from a PDF | `create_template` |
| Email documents to signers | `send_documents` |
| Find signed or pending submissions | `search_documents` |

The fifth tool, `load_template`, completes the set.